**Where does `param.SetJSON` come from? My older Go project using the Anthropic SDK can't find it.**

Check the version first, because `param.SetJSON` requires Anthropic Go SDK v1.20.0 or later. Then check the import:

```go
import "github.com/anthropics/anthropic-sdk-go/v2/packages/param"
```

The function attaches raw JSON to a request parameter value, as in `param.SetJSON(b, &params)`, where `b` holds the stored JSON and `params` is, for example, an `anthropic.MessageNewParams`. For rebuilding parameters from saved JSON, it is the preferred tool over the more general `param.Override[T](any)` for two reasons: you don't have to spell out the type parameter, and the call makes it plain to readers that a round trip is intended.